**I have a business idea but no technical background. Is there an example of someone like me earning real revenue from something built on Lovable?**

Anthropic's case study on Lovable gives one. Alan, a non-technical founder, set out to fix healthcare staffing. He built an AI-powered staffing platform on Lovable in five months, and the case study reported that it was generating a million dollars in revenue. Lovable turns a plain-language description of an app into production-grade software, and the case study offers Alan's platform as an example of people closest to a problem creating the software to solve it.